Each of the five services behind a homework-help site logs the tokens it sees in Claude's responses. Summing those logs is the site's only measure of consumption, and the finance team is uneasy about booking expenses from it.

For a Claude Console organization, the Usage and Cost API addresses both concerns. Its usage endpoint, `/v1/organizations/usage_report/messages`, gives precise token counts and usage patterns, so response token counting stops being the sole measure. The API also supports cost reconciliation: finance and accounting staff can match their internal records with Anthropic billing, and cost data is served at `/v1/organizations/cost_report`.

Calls need Admin API credentials, and keys scoped to a single workspace don't work. Because this API is legacy, a new integration is better started on the Usage and Cost Analytics API, currently in beta.